Some Claude Enterprise organizations want a second person to sign off before a member's skill or plugin enters the organization library, and again whenever a new version comes in. The sign-off can come from an Owner or from someone whose role sets Libraries to "Can manage", but never from the submitter. That approver also picks the audience, either the whole organization or specific groups. Setting Publishing to "Requires review" produces this behavior.